`global.anthropic.claude-opus-5-5` is an inference profile ID, the kind of identifier to pass when calling a Claude model on Amazon Bedrock's `bedrock-runtime` endpoint. It has two parts: the prefix `global.` and the base model ID `anthropic.claude-opus-5-5`. Another example of a prefix is `us.`. The prefixes for each model are listed under API model IDs in the documentation for Claude on Amazon Bedrock (`bedrock-runtime`).